**I already scale Claude's clicks up to my 2560x1440 display. That's all the conversion a desktop driver needs, right?**

That covers one direction only. When the screenshots from a computer toolset driver (a subclass of the beta `BetaAbstractComputerToolset20260801` in the Anthropic Python or TypeScript SDK) differ in size from the display, the driver converts both ways. Points from Claude go from screenshot pixels to display pixels. The cursor position you report back goes from display pixels to screenshot pixels.

Two rules apply to the screenshot size too: keep it fixed for the entire session, and match the display's aspect ratio. For your 2560x1440 display, 1280x720 screenshots fit, and Claude's `[640, 360]` becomes `(1280, 720)` on the display. A cursor at `(1280, 720)` is reported as `(640, 360)`.